`contract_version` is a required integer on the pulse day record, the daily per-site row written by `morning-plant-pulse` in Anthropic's claude-for-manufacturing plugin. The contract is at version 1. If a reader meets a record whose `contract_version` is older, it reads the fields it knows and treats the rest as absent, following the contracts README, which holds the rules that govern every contract. The field opens each sample record:

```yaml
contract_version: 1
record_key: Fairview_2026-08-30
```